# How to track down a document that Claude can't find in Microsoft 365

These steps apply when Claude's Microsoft 365 connector is connected and Claude fails to locate a document that you know exists. The connector uses delegated access, which means Claude can read only what your own Microsoft 365 account can already read.

1. **Open the document yourself.** Go to Microsoft 365 directly and confirm that the document opens for you.
2. **Look at where it is stored.** The file has to be in SharePoint or OneDrive. A copy that exists only on your computer doesn't count. SharePoint requires a work or school account, while a personal Microsoft account connects OneDrive and Outlook.
3. **Consider its age.** A document uploaded recently can take time to index. Wait, then ask Claude again.
4. **Give the exact filename.** Ask Claude to search for the name as it appears on the file.
5. **Name the site.** With a work or school account, tell Claude which SharePoint site holds the document.
6. **Compare with SharePoint's own search.** If SharePoint finds the document and Claude doesn't, bring in your Microsoft 365 administrator. Ask them to see the Claude help center entry titled "Claude doesn't find files that SharePoint search finds", at https://support.claude.com/en/articles/12542951-set-up-the-microsoft-365-connector#h_cfbc8cb240.